**Blocking** is the label that the Claude plugin directory's validation report puts on a finding with the Blocks result. The report appears in the plugin submission form of the developer portal after you select **Validate**. While a finding has this label, you can't submit the plugin. Fix the problem and validate again: push the fix, then select **Re-validate** on the **Source** step of the same form.